**How usage limit resets and the 5-hour window are worded**

A clock time such as "Resets at 3:10 PM" is how the Claude Code extension for VS Code began showing usage limit resets on October 27, 2026, in version 2.1.312. That release also renamed the usage window of five hours. Usage limit messages had called it the "session limit", and both those messages and the VS Code reset text were changed to say "5-hour limit".